The `skills` field of a Claude Code subagent names skills for that subagent to preload. Version 2.1.295 of Claude Code changed subagents to preload at most 32 skills from the field, each of them once. Skills beyond the cap are not necessarily out of reach: a subagent that has the Skill tool can still invoke the rest.